**What stays the same when requesting cost data on different platforms**

Moving a Get Cost By Dimension call from the Claude API to Claude Platform on AWS or to Google Cloud (Anthropic managed) changes the host and the credentials, but two headers carry over unchanged in the example requests. One gives the API version, `2026-10-21`, and the other names the beta, `analytics-usage-cost-2026-08-24`. In curl, for the beta endpoint `GET /v1/organizations/analytics/cost`, they are written as the `anthropic-version` and `anthropic-beta` headers:

```bash
-H 'anthropic-version: 2026-10-21' \
-H 'anthropic-beta: analytics-usage-cost-2026-08-24'
```